**Our MCP tool backs up three databases, 10 minutes apiece, and Claude Code connects to the server at a URL. Is one progress update per database enough?**

No. Over HTTP, Claude Code's idle timeout, the longest a tool can go without sending a progress update or a result, is five minutes by default. The call would end partway through the first backup.

Send updates often enough that the timer never gets close to the idle timeout. Keep them well under five minutes apart: that's the shorter of the two defaults (stdio allows 30 minutes), so the tool is covered on either connection. Since each backup takes several minutes, report while the tool waits, for example every 30 seconds, and set a maximum time to wait in case a backup never finishes.